A Claude Console organization is required to receive the API credits of a Claude Max, Ultra, or Team plan. Subscribers who lack one can create it at platform.claude.com first or during the claim flow. Pick the organization where you intend to build: each plan links to one organization, each organization takes credits from one plan, and you can't change the link yourself. Switching later means contacting support.